# Troubleshooting: MCP events do not reach Claude Code

**Symptom.** An MCP server implements the Events extension (`io.modelcontextprotocol/events`), which lets a Model Context Protocol client subscribe to upstream events and receive them by poll, push or webhook. Connected to Claude Code, it delivers nothing.

**Check 1: the delivery mode.** The community-maintained MCP Extension Support Matrix lists Claude Code's Events support as poll and push. When an entry names modes, the client supports only those modes, so webhook delivery is not available in Claude Code. A server that relies on webhooks alone has no mode in common with it. Offer poll or push.

**Check 2: the declarations.** MCP extensions are always opt-in. The client uses Events only if the client and the server both declare it in the `extensions` field of their capabilities. Confirm that the server lists the exact identifier `io.modelcontextprotocol/events`.

**Check 3: where the server was tested.** Success in another host application does not carry over automatically, because hosts support different modes. The matrix gives these entries:

| Host application | Events delivery modes |
| - | - |
| Claude Code | Poll, push |
| OpenCode | Push only |
| Docker Agent | Push only |
| Hermes Agent | Webhook only |
| OpenClaw | Webhook only |

Events that arrived in Hermes Agent or OpenClaw came by webhook, which Claude Code lacks. Events that arrived in OpenCode or Docker Agent came by push, a mode Claude Code shares.

**Check 4: the specification version.** Most listed Events implementations predate SEP-3415 reaching Final and track the draft specification.